**I assumed webhook receivers have to answer with exactly 200 OK. Our framework returns 204 for empty responses. Will Anthropic treat my Managed Agents webhook deliveries as unacknowledged?**

A 204 works. An endpoint acknowledges a Claude Managed Agents webhook delivery by returning any HTTP status in the 2xx range, so 200 has no special standing. A Python Flask handler can finish with an empty body:

```python
return "", 204
```

Use the same response when you recognize a duplicate. If the event's top-level `id` is one you have already processed, skip the work and still return 204, which acknowledges that delivery. A request that fails signature verification in the SDK's beta `client.beta.webhooks.unwrap()` call is a different case: a handler can answer it with 400, which falls outside the 2xx range and acknowledges nothing.